A backend developer maintains her company's small internal HTTP wrapper for administrative calls to the Claude API. She is adding a function that retires a trusted identity provider and must decide which headers the function's signature should demand. The call is the beta Archive Federation Issuer endpoint, `POST /v1/organizations/federation_issuers/{federation_issuer_id}/archive`, where a federation issuer is a registered external OIDC identity provider. It accepts two headers, and both are optional: `anthropic-version`, a string, and `anthropic-beta`, an array of AnthropicBeta values. She can model both as optional arguments and set a version like this:

```
anthropic-version: 2026-10-21
```

Authentication is separate from these two and is required. The request must carry an OAuth access token with the `org:admin` scope, and an Admin API key is not accepted.